**I'm porting my Managed Agents cleanup job from Claude Platform on AWS to Google Cloud (Anthropic managed). Where does the workspace ID go when I delete a session resource?**

It moves from a header into the URL. For the beta Delete Session Resource endpoint, Anthropic's Claude Platform on AWS example identifies the workspace with a header:

```
anthropic-workspace-id: $ANTHROPIC_AWS_WORKSPACE_ID
```

The Google Cloud (Anthropic managed) example sends no such header. There the workspace ID is a path segment, `workspaces/$ANTHROPIC_GOOGLE_CLOUD_WORKSPACE_ID`, in the address of the DELETE request:

```
https://claude.googleapis.com/v1/projects/$ANTHROPIC_GOOGLE_CLOUD_PROJECT/locations/global/workspaces/$ANTHROPIC_GOOGLE_CLOUD_WORKSPACE_ID/invoke/v1/sessions/$SESSION_ID/resources/$RESOURCE_ID
```

The variable name changes as well, from `ANTHROPIC_AWS_WORKSPACE_ID` to `ANTHROPIC_GOOGLE_CLOUD_WORKSPACE_ID`. Both examples still send `anthropic-version: 2026-10-21` and `anthropic-beta: managed-agents-2026-04-01`.